A graduate student in hydrology has rewritten the script that cleans his river sensor data. His lab has Anthropic's Engineering plugin, from the repository anthropics/knowledge-work-plugins, and he wants to know what to type to get the rewrite looked over.

The plugin's code-review skill is invoked as a slash command followed by the thing to review:

```
/code-review <PR URL or file path>
```

Its argument hint reads "<PR URL, diff, or file path>", so the argument can be the address of a pull request (PR), a diff, or a path to a file. The student has no pull request, so he gives the path to his script.

If he typed the command with nothing after it, the skill has an instruction for that case: when no specific file or URL is provided, Claude is told to ask what to review.